**The flags of `ant messages create`**

`ant messages create` issues a Messages API request from the terminal through `ant`, Anthropic's CLI for the Claude API. Three flags describe the request. `--model` takes a model ID, here `claude-opus-5-6` for Claude Opus 5.6. `--max-tokens` takes a number such as 1024. `--message` takes a quoted value with a `role` and a `content`.

```bash
ant messages create \
  --model claude-opus-5-6 \
  --max-tokens 1024 \
  --message '{role: user, content: "Hello, Claude"}'
```